# Review notes: a cost spreadsheet for Claude models

A teammate submitted these assumptions for a tool that estimates Claude API spending, with prices per million tokens (MTok):

```text
cache read        = 10% of input price, all models
Sonnet 5.6 writes = $2.50 per MTok, any duration
Sonnet 5.6 base   = $2 input, $10 output
batch discount    = 50%, input only
```

**Line 1 needs a per-model value.** Prompt cache reads are priced as a share of the base input price, and the share varies. It is 2.5% on Claude Fable 5.2, Claude Fable 5.1, Claude Mythos 5.2, and Claude Mythos 5.1. It is 5% on Claude Opus 5.6, Claude Opus 5.5, Claude Sonnet 5.6, and Claude Sonnet 5.5. Ten percent holds only for the other models. As written, the sheet would show $0.20 for a Claude Sonnet 5.6 read, double the true $0.10 / MTok.

**Line 2 merges two prices.** On Claude Sonnet 5.6, $2.50 / MTok is the 5-minute cache write. The 1-hour write costs $4 / MTok and needs its own row.

**Line 3 is correct** for Claude Sonnet 5.6.

**Line 4 understates the saving.** The Batch API takes 50% off output as well as input.

**Suggested addition.** The tool should include the rest of the current lineup, with input / output prices and comparative latency. Claude Fable 5.2 is $8 / $40 and Claude Opus 5.6 is $4 / $20, both rated Moderate. Claude Haiku 5.5 starts from $0.10 / $0.50 and is rated Fastest, while Claude Sonnet 5.6 is rated Fast. A footnote should say that prompt length, output length, and thinking effort all affect actual latency.